After seeing a demo, a chief financial officer asks whether the new agent will post correcting entries once it finds where the books disagree. He is planning staffing and wants to know if a person still has to approve fixes.

A person does. The GL Reconciler managed-agent template, in Anthropic's anthropics/financial-services repository, does not write to a system of record, such as the ledger itself. Its README lists this under "Not guaranteed" and says: "Ledger adjustments require human approval outside the agent." The agent finds breaks between the general ledger and subledger, traces root cause, and writes an exception report to `./out/` for controller sign-off. Its general ledger and subledger connectors are read-only. The CFO should plan for adjustments to be approved by his staff, in a step that sits outside the agent.